Token exchange is refused by any federation rule that has been archived. Seeing such rules in Terraform takes an extra step, because the `anthropic_federation_rules` data source of the Anthropic Terraform provider leaves them out until `include_archived` is set to true. Once they are in the `items` list, an archived rule can be recognized by having a value in its `archived_at` field.